**Q: We're a small shop and have no CAD tool hooked up at all. My understanding is that I can still type up the design variants myself and hand them to `trade-study-report` in the claude-for-manufacturing plugin. Is that right?**

Yes. In Anthropic's claude-for-manufacturing plugin, `trade-study-report` is document-only, and the contract for its input, the variant manifest, requires that a person can fill one in by hand when no CAD backend is available.

Three rules follow from that requirement. The manifest must be a flat table that a mechanical engineer can fill in a spreadsheet, not a CAD-internal dump. Every CAD-specific field must be optional. The consuming skill must not require anything that only a CAD tool could produce. The required core is therefore small, and the CAD fields sit around it.